The Zoom Video Management API has the base URL `https://api.zoom.us/v2`, according to the Video Management reference file in the Zoom plugin for Claude (a partner-built plugin in Anthropic's knowledge-work-plugins repository). Its endpoint paths, such as `/video_management/channels`, are relative to that base. The same file names the canonical OpenAPI JSON for the API, the document that it mirrors:

```
https://developers.zoom.us/api-hub/video-management/methods/endpoints.json
```